Six separate tasks on Etsy listings each have their own skill in one Claude marketplace plugin. Setting category, colour, occasion or holiday is bulk-edit-attributes; changing prices is bulk-edit-prices; adding tags is bulk-edit-tags; moving listings to another delivery profile is change-shipping-profile; timing a change for later is schedule-bulk-edit; and reverting a bulk edit is undo-bulk-edit. All six skills are included in the plugin Bulk Edit Listings for Etsy.